**New to this: QuickBooks says my gross margin is 100%, but we definitely spend money. What could be going on?**

One cause is where the costs were booked. The QuickBooks report traps file in Anthropic's Small Business plugin notes that costs booked to an operating expense account never reach `totalCogs`, the field for cost of goods sold (COGS). With that field empty, gross margin reads 100% even though the business plainly has costs. The file gives the plugin's skills a rule for this case: when `totalCogs` is 0 and expenses are not, they should say that the books have no cost-of-goods split and should not report a 100% margin.